Omitting the geography from a request on Claude Models on Google Cloud (Anthropic managed) sends it with the `"global"` default, so inference may run in any available geography. An administrator cannot change this for the workspace: the allowed list includes all geos, both it and the default are read-only in the Claude Console, and workspace geo is fixed as well. The only way to get US-only inference is per request, by setting `inference_geo: "us"`.